Chris Rohlfs of MagicSchool, a K-12 AI platform, said that when a moderation tool raises too many flags for perfectly normal content, educators stop looking to it as a meaningful signal. Being precise about when there is an issue and why it is troubling is therefore key for safety, in his view. MagicSchool's own tool used to give false alarms; Rohlfs said the partnership with Anthropic and advances to the moderation system achieved a 3x reduction in incorrect flagging across key categories.